A ✓, 🟡 or 🔴 mark with one-line reasoning is assigned six times when an invention disclosure is screened under Anthropic's IP Counsel plugin. One mark goes to novelty signals, one to obviousness flags, and one to § 101 eligibility. The remaining three cover public disclosure / bar dates, detectability, and strategic value. This six-screen pass is run by the `invention-intake` skill of the ip-legal plugin in the anthropics/claude-for-legal repository.